An engineer at a surveying firm copies a recent desktop automation example that declares `computer_toolset_20260801`, then remembers that the firm's mapping assistant is pinned to Claude Opus 4.7. Will the example carry over unchanged?

It won't. Claude Opus 4.7 supports computer use (screenshot, mouse and keyboard control of a desktop) only through the `computer_20251124` tool version, and that version requires a beta header. The same restriction covers Claude Opus 4.6, Claude Sonnet 4.6 and Claude Opus 4.5.

The engineer has two options. Staying on Claude Opus 4.7 means declaring `computer_20251124` and sending the required beta header. Using the newer toolset means moving to a model that accepts it, such as `claude-opus-5-6`, where the `{"type": "computer_toolset_20260801"}` entry in the Messages API `tools` array works with no beta header.